In January a new student inherits an eviction case from someone who finished in December. She dreads calling the client and asking him to repeat his whole story, and the clinic manager separately wants assurance that the file is complete.

A communications log addresses both concerns, according to the `/client-comms-log` skill in Claude for Law School Clinics, the legal-clinic plugin from Anthropic's claude-for-legal repository. The first benefit is continuity at handoff: the next semester's student takes over and reads the log, so she does not re-ask the client questions he has already answered. The second is file retention. The skill states that law school clinics have obligations to maintain complete client files and that communication history is part of such a file. The same per-case, dated record of calls, emails and meetings serves the student and the manager.